At a pottery studio, the terminal asks "Allow this? y/n" before the agent alters a kiln schedule, and the potter may take minutes to wash her hands and reply. The prompt is a bare `input()` call, and the kiln's temperature library is synchronous too.

The app runs the Claude Managed Agents session tool runner, the Python SDK helper that executes allowed custom tool calls, beside an async event loop. In that arrangement neither the developer-written `approve()` nor any async tool may block. Blocking work goes through `asyncio.to_thread`:

```python
import asyncio
from anthropic import beta_async_tool

async def approve(event) -> bool:
    answer = await asyncio.to_thread(input, "Allow this? y/n ")
    return answer == "y"

@beta_async_tool
async def kiln_temperature(kiln: str) -> str:
    return await asyncio.to_thread(read_kiln, kiln)  # read_kiln is the studio's code
```

The event loop awaits `approve(event)` before sending its `user.tool_confirmation`. When the studio is empty and the run is unattended, `approve()` should deny.